Renaming a plugin that is already listed in Anthropic's directory, or rewriting its short description, takes a new published version, since both values track whichever version is live. The edit is made in the repository, in `plugin.json` or the README. Before submission the fix is shorter: update the same files and run **Validate** again. The developer portal displays what it read from them on the **Listing details** step.